`managed-agents-2026-04-01` is the required beta header for Claude Managed Agents webhooks, the feature that notifies an HTTPS endpoint about major state changes such as a session reaching its budget or terminating. Webhooks are in beta on every model, on both the Claude API and Claude Platform on AWS, and this single value is the only beta header they require.

```
managed-agents-2026-04-01
```